Moving a design from designers to engineers can involve four services in turn: Figma for exporting the design, Drive for storing the assets, Linear for creating development tasks, and Slack for notifying the team. A sample skill from Anthropic gives each service's MCP connection its own phase, ending with this one:

```markdown
### Phase 4: Notification (Slack MCP)
1. Post handoff summary to #engineering
2. Include asset links and task references
```

This design-to-development handoff is how "The Complete Guide to Building Skills for Claude" demonstrates the multi-MCP coordination pattern.